A nightly inventory job at a large manufacturer fails while listing the company's integrations. The on-call engineer has watched it retry several times with the same result and asks whether more attempts are worthwhile.

They are not, when the error is `too_many_connectors`. The beta Connectors API on the Claude Platform returns this code with HTTP status 400 in two situations. The organization may have more connectors than the endpoint can list, or, when the `enabled` filter is used, it may have more connector tool restrictions than the endpoint can filter by. Retrying will not help in either case.

The engineer should stop the retries and read the error message, which says whether listing without `enabled` will help. The error's details object is `BetaTooManyConnectorsErrorDetails`, carrying `error_code: "too_many_connectors"`.